A backend engineer at a furniture shop must pass each shopper's profile, cart and current page to the agent on every request. She also noticed the model can ask a search tool for any number of results.

The reference agents in anthropics/commerce-agents settle both points. Per-request context, meaning the profile, cart, memory facts, page and store context, sits inside the same fence (the labeled wrapper) used for third-party content. It goes in a system message placed after the user's message, and `build_dynamic_context` in each role's `prompt.py` builds it. Context blocks supplied by the backend have their own cap. As for the search size, a result count supplied by the model is clamped to `max_search_results` by `clamp_limit` in `commerce_common/execution.py`, so a request for more than the configured maximum is brought down to that maximum.